On a tightly limited Linux build server, systems administrator Ingrid updates Claude Code and finds that it won't launch. The earlier version ran on the same machine.

Claude Code 2.1.339 changed the binaries for every platform to be compiled ahead of time, and it changed what the program needs in order to start. Ingrid has these things to check:

- On Linux and macOS, the stack limit must be at least 540 KB.
- On Linux, it may fail to start with `vm.overcommit_memory=2`.
- On Linux, it may fail at some `ulimit -d` values under 7 GB.
- On Linux, it may fail when run as x64 under Rosetta with its cache on.

If her launch scripts set Bun's environment variables, those need a look too. The new binaries ignore `BUN_INSPECT` and most `BUN_OPTIONS` flags.